A plain `break`, with no error thrown and no tool executed, handles two `stop_reason` cases in the streaming beta tool runner of the Claude TypeScript SDK. The first is `refusal`, because a refusal can cut a `tool_use` block off mid-input. The second is `end_turn` on a message that contains a `tool_use` block, because after a fallback that block can be the call made by the model that refused.

```typescript
const message = await messageStream.finalMessage();
const hasToolUse = message.content.some((b) => b.type === "tool_use");
if (message.stop_reason === "refusal") break;
if (hasToolUse && message.stop_reason === "end_turn") break;
```